**Is there anything in the Zoom plugin for Claude that helps with putting a Zoom meeting inside my own app?**

Yes. The partner-built Zoom plugin for Claude, in the GitHub repository anthropics/knowledge-work-plugins, includes a slash workflow called `/build-zoom-meeting-app`, implemented as a skill with the name `build-zoom-meeting-app`. Its purpose is building or embedding a Zoom meeting flow. The skill is meant for four situations: implementing Meeting SDK joins, embedding meetings in web or mobile apps, building meeting lifecycle flows, and deciding between Zoom's Meeting SDK and its Video SDK. An in-app meeting embed falls directly under the second of these.